To let dispatchers step back through earlier screens, a bike-share maintenance app keeps every fetched screen of Claude Managed Agents (beta) sessions in browser memory. The developer would like to drop that cache and ask the server for the earlier screen.

For sessions, the server can do this. `GET /v1/sessions` returns a `prev_page` cursor, an opaque value that points to the previous page, and it is currently the only Managed Agents endpoint with backward pagination. The app reads `prev_page` from the response and sends it as the `page` query parameter:

```
GET /v1/sessions?page=<prev_page value>
```

On the first page, `prev_page` is `null`, so there is nothing earlier to request. The Anthropic SDKs do not take this step for the app, because their auto-pagination follows `next_page` and moves forward only. Lists from other endpoints have no `prev_page` field, so going back there still depends on the app's own bookkeeping.